**Getting 400 `connector_request_approved` on a deny call. Meaning?**

The Connector Request, which gathers members' requests for one directory connector, is already `approved` and no member is waiting on it, so it cannot be denied. In that state the Claude API's Deny Connector Request endpoint (`POST /v1/organizations/connector_requests/{directory_connector_id}/deny`) returns HTTP `400` with `connector_request_approved` in `error.details.error_code`.

If your aim is that members should not be able to ask for the connector again, set a Connector Request Block instead of denying. This applies to the Connectors API, which is in beta, needs the `anthropic-beta: ce-connectors-2026-09-16` header, and is available to Claude Enterprise organizations only, apart from those with HIPAA readiness enabled.